Follower growth, page views, post impressions, clicks, reactions, comments, shares and engagement rate describe the organic performance of a LinkedIn company page, and breakdowns of followers and visitors by industry show who the audience is. In Windsor.ai for Local Business, a plugin in the Claude marketplace, this LinkedIn data is covered by the skill called `linkedin-pages`.